**The smallest text editor definition and what can be added**

Two fields, `type` and `name`, are all that is required to define these text editor tools in Claude's beta Messages API. A developer can then add the booleans `strict` and `defer_loading`, an array of maps in `input_examples`, and the fields `cache_control` and `allowed_callers`, none of which is required. The versions that share this field list are `text_editor_20250124` (`BetaToolTextEditor20250124`) and `text_editor_20250429` (`BetaToolTextEditor20250429`).

```json
{
  "type": "text_editor_20250429",
  "name": "str_replace_based_edit_tool"
}
```